What `interrupt()` resolves with in the TypeScript Agent SDK depends on the Claude Code CLI behind the session. A CLI older than v2.1.205 sends back an empty success payload, and the result is `undefined`. A CLI at v2.1.205 or later that lists `interrupt_receipt_v1` in `SDKSystemMessage.capabilities` sends a receipt with a `still_queued` string array and an optional `cancelled` string array. That receipt's type is `SDKControlInterruptResponse`.

```typescript
function pendingIds(receipt: SDKControlInterruptResponse | undefined) {
  return receipt?.still_queued; // undefined when the CLI sent no receipt
}
```